# Worked Example: Counting Calls in an Orchestrator-Workers Run

A developer runs the Python implementation from the Claude Cookbook recipe "Orchestrator workers" (December 19, 2024) and wants to know what one request involves. The orchestrator is the LLM call that plans subtasks, and each worker is an LLM call that completes one of them.

**Number of calls.** The pattern requires N+1 LLM calls, where N is the number of workers and the extra call is the orchestrator. Suppose the orchestrator creates three subtasks. The run makes 3 + 1 = 4 calls. With six subtasks it makes 7. Every added worker raises cost, and in this implementation it raises latency as well.

**Order of calls.** The recipe's code is sequential. In the three-subtask run, the orchestrator plans, worker one runs, then worker two, then worker three, never two at once.

**Improving speed.** The recipe suggests parallelizing worker calls with `asyncio` or thread pools. The total stays at four calls, but the three workers no longer queue behind each other.

**Balancing cost and quality.** One call plans and three execute, so the roles can use different models. The recipe suggests considering Claude Opus as the orchestrator and Claude Haiku as the workers, without naming versions.

**Other suggested enhancements.** Experimenting with orchestrator strategies, such as asking for more or fewer subtasks, changes N directly. Retry logic for failed workers repeats a call whenever one fails. A synthesis phase, in which an LLM combines the worker outputs, adds further LLM work after the workers finish. These last two fall outside the basic N+1 count, so include them in an estimate if you build them.